**Loud and quiet breakage in the `anthropic` Python SDK 1.x**

Some removals in version 1.x of the `anthropic` Python SDK stop a program at the offending line, while at least one lets it run on with a different answer. The two kinds call for different searches.

Removed names are the loud kind, because imports and references to them break. The beta type `anthropic.types.beta.BetaBase64PDFBlockParam` no longer exists, and `anthropic.types.beta.BetaRequestDocumentBlockParam` is the identical type to substitute everywhere. The HTTP type aliases went too, as the SDK's HTTP layer moved from `httpx` to its maintained fork `httpx2`. `anthropic.Transport` becomes `httpx2.BaseTransport`, `anthropic._types.AsyncTransport` becomes `httpx2.AsyncBaseTransport`, and both `anthropic.ProxiesTypes` and `anthropic._types.ProxiesDict` give way to `httpx2.Proxy`. Two names have no successor: `anthropic.HUMAN_PROMPT` and `anthropic.AI_PROMPT` were dropped outright, so search-and-replace cannot fix code that uses them.

The quiet kind involves the two sorts of stream object. A raw stream comes from `create(stream=True)` and is an `anthropic.Stream` or `AsyncStream`. The helper `client.messages.stream()` produces a `MessageStream` or `AsyncMessageStream`. A compatibility shim once let helper streams pass an `isinstance` test against `Stream`, with a `DeprecationWarning`. Version 1.x removed both the shim and the warning, so the test simply yields `False`:

```python
import anthropic
from anthropic.lib.streaming import MessageStream

with client.messages.stream(...) as stream:
    isinstance(stream, anthropic.Stream)  # False on 1.x
    isinstance(stream, MessageStream)     # the check to use
```

Since `anthropic.Stream` still exists, each such check has to be read in context. It stays as written only where the value really is a raw `create(stream=True)` stream.